Forty tools come from the server that Priya, a data engineer, has connected to her agent on Amazon Bedrock. She does not want to repeat the same rule forty times.

The Anthropic Terraform provider offers one place for a server-wide setting. In the `anthropic_beta_bedrock_agent` resource, which defines a Managed Agents agent on Amazon Bedrock, `tools.mcp_toolset.default_config` is the default configuration for all tools from one MCP server. It has two attributes, both optional. `enabled` is a Boolean for whether tools are enabled by default. `permission_policy` is the default permission policy for tools from that server.

```terraform
tools = [{
  mcp_toolset = {
    mcp_server_name = "warehouse"
    default_config = {
      enabled           = true
      permission_policy = { always_ask = {} }
    }
  }
}]
```

The value of `mcp_server_name`, an example here, must match a server name from the `mcp_servers` array. Individual tools can still depart from these defaults through entries in `configs`.